A help desk lead at a small charity has a support technician who spots little software fixes every week but has never written production code, and she wonders whether that person could ever contribute a change directly. Anthropic's case study of Mid-Ohio Food Collective, Ohio's largest food bank, describes one instance. A technical support team member who was not an engineer was set up on Claude Tag, which the team briefs in Slack to work through the codebase and open pull requests, meaning proposed code changes submitted for review. She was talked through her first task by phone. By the time Director of Software Engineering Mark Mollenkopf got home, her pull request was waiting in Slack, and it went to production the next day. "She's not an engineer. She is now," Mollenkopf said. At the Food Collective, nothing merges without a human engineer's approval and passing automated tests.